**Q: Quick check: the Claude API beta for adding and removing tools mid-conversation covered Opus 4.8 too, right?**

Right. When Anthropic announced the mid-conversation tool changes feature on July 24, 2026, its changelog listed four models on which it was in beta: Claude Fable 5, Claude Mythos 5, Claude Opus 5, and Claude Opus 4.8. The feature lets a developer change a conversation's tool list from one turn to the next while the prompt cache stays intact, and Claude Opus 4.8 was named alongside the three other models.